Failing turns in the Claude tab of Claude Desktop on 3P (19.39161.1 or later) can come from the path that requests take to the inference provider. Sessions in Manual mode send requests asking the provider to review shell commands, and a refusal of those requests along the way can break the turn. Organizations with their own proxy address this by configuring it to forward every request without changes.